Stefan, a developer at a hotel group, had the lookup working: a staff question about check-out rules reliably surfaced the right paragraph of the operations guide. His code then sent Claude only the question, so the paragraph was never used.

The missing piece is the final prompt of a retrieval-augmented generation (RAG) pipeline. It combines two things: the user's question and the most relevant text chunk that retrieval found. With both in the prompt, Claude can give an informed answer based on the specific information in the knowledge base. Claude Academy's example pairs the question "How many bugs did engineers fix this year?" with the software engineering chunk of a company document. Stefan needs to do the same, placing the retrieved check-out paragraph and the staff member's question in one prompt and then sending that enhanced prompt to Claude for a response.